**How much `error_description` reveals about a link conflict**

For `user_profile_already_linked` in Claude Platform OAuth linked billing (beta), `error_description` identifies only which side is taken. Text starting `This organization already has an active connection` means the customer's Claude organization is connected through another of the app's user profiles. Text starting `This user profile already has an active connection` means the profile sent is connected to another organization. The error never names the profile that holds the connection, and Anthropic doesn't show which organization a profile is linked to.